**Q: I maintain several Ruby apps pinned to different SDK versions. When did the Anthropic Ruby SDK pick up Opus 4.7, Opus 4.8 and the models numbered 5?**

The Anthropic Ruby SDK added those model IDs over five releases between April and July 2026:

| Model ID | SDK version | Release date |
|---|---|---|
| `claude-opus-4-7` | 1.35.0 | 2026-04-16 |
| `claude-opus-4-8` | 1.44.0 | 2026-05-28 |
| `claude-mythos-5` | 1.47.0 | 2026-06-09 |
| `claude-fable-5` | 1.47.0 | 2026-06-09 |
| `claude-sonnet-5` | 1.52.0 | 2026-06-30 |
| `claude-opus-5` | 1.59.0 | 2026-07-24 |

Only `claude-mythos-5` and `claude-fable-5` arrived together. An app on 1.59.0 or later has a version that came after all six additions, while one pinned to 1.52.0 predates `claude-opus-5`.